A nurse named Joanne wants to sanity-check her retirement plan but has no idea which kind of analysis to request. She has heard of simulations and tax ladders and worries she will ask for the wrong one.

With Claude Opus 5.5 she does not need to pick a method. She can describe her circumstances and what she hopes to learn, and Opus 5.5 works out an analytical approach from that context by itself. A useful prompt states her age, the age she hopes to retire, her account types and balances, household incomes, monthly spending and the year the mortgage ends. It can close with an open question:

```
Where does this plan break and what are the highest-leverage moves?
```

Her uploaded financial documents fill in the detail. Joanne should review whatever strategies come back with a qualified financial professional before acting on them.